An engineering lead at a retailer learns poorly from slides. He wants practice breaking one large AI agent into smaller parts, and he wants to see test results after each step so he knows what his edits changed.

The Code with Claude session on composing multi-agent systems with skills and MCP is built around that kind of practice. Participants inherit a 402-line inventory agent. They decompose it live on Claude Managed Agents, and they run evals, meaning checks of the agent's behavior, after every change to see what flips.

The exercise is how the session teaches its subject, a decision framework for when logic belongs in a tool, a skill, or a subagent. In the words of its description, "You'll learn the decision framework by doing."